**How do I pass arguments when calling a tool from the command line with the MCP Inspector? I can list tools fine but I'm stuck on calling one.**

Use `--method tools/call` with `--tool-name`, then add one `--tool-arg key=value` per argument. Typing is driven by the tool's input schema: the MCP Inspector CLI looks at how the tool declares each property and sends your value as a string, number, object and so on to match.

```bash
mcp-inspector --cli <server> --method tools/call --tool-name mytool \
  --tool-arg key=value --tool-arg count=1 --tool-arg 'options={"format":"json"}'
```

Here `<server>` stands for however you select the server: a stdio command, a URL with its `--transport` flag, or `--config` plus `--server`. Without a global install of `mcp-inspector`, use `npx @modelcontextprotocol/inspector` as the prefix.